**Quick rundown of the `Anthropic\Client` credential arguments in PHP v1?**

Anthropic PHP SDK v1 takes one credential, from `apiKey`, `authToken`, or `credentials`. Three rules cover what you pass:

- More than one throws `\InvalidArgumentException`, as `new Client(apiKey: $key, authToken: $token)` does.
- Exactly one is used alone, with nothing read from the environment or from a profile on disk. `new Client(authToken: $token)` sends only the token even when `ANTHROPIC_API_KEY` is set, whereas earlier versions sent the environment's key with it.
- Only `null` counts as not passed.

The last rule catches people whose config defaults to an empty string. An empty string counts as passed, so `new Client(apiKey: '')` builds a client that sends no credential.